**Proving pod identity where kubelet-issued credentials are banned**

The GKE add-on's admission policy forbids any kubelet-issued credential inside a sandbox pod, so self-hosted Claude Managed Agents sandboxes identify themselves another way there. The dispatcher, `cma-dispatcher`, creates each sandbox directly and generates a random value for that sandbox only, stored in a Secret read by nothing but the identity-proving `fetch` container. Repeated presentations of the value succeed for as long as the sandbox exists, provided they come from the address of the sandbox's running pod. This per-sandbox random value is called the nonce.